A Ruby service, a PHP site and a C# backend can each hand refusal retries to their Claude SDK. So can projects in Java, Go, TypeScript and Python. All seven SDKs include middleware that resends a refused request to a backup model chosen by the developer. The feature is named client-side fallback, it is in beta, and it applies to the SDK's beta Messages methods.